An operations analyst at a consulting firm has inherited a Zoom account whose list of tracking entries has grown untidy. He needs to see them all, add one, fix another and remove a few, and he would rather script the work than click through it.

The Tracking Field tag of the Zoom Meetings API offers five operations for this, as listed in the Meetings reference of the Zoom plugin for Claude:

```
GET    /tracking_fields            trackingfieldList
POST   /tracking_fields            trackingfieldCreate
GET    /tracking_fields/{fieldId}  trackingfieldGet
PATCH  /tracking_fields/{fieldId}  trackingfieldUpdate
DELETE /tracking_fields/{fieldId}  trackingfieldDelete
```

The collection path lists tracking fields with GET and creates one with POST. The path with `{fieldId}` gets, updates or deletes a single tracking field. The operation IDs on the right all begin with lowercase `trackingfield`, and every path is relative to `https://api.zoom.us/v2`.